Weeks ago, Gareth switched off extended thinking in Claude Code through an environment variable and forgot about it. Facing a stubborn firmware bug, he raised the effort level to `xhigh` and got this:

```text
API Error: Effort 'xhigh' isn't available with thinking turned off on this model · run /effort high to continue, or turn thinking back on (unset MAX_THINKING_TOKENS=0)
```

His two settings conflict. Extended thinking is off while the effort level is above `high`, and the selected model doesn't accept that combination, so the API rejected the request.

Gareth can resolve it from either side. To leave thinking off, he lowers effort to `high` or below, for example with `/effort high`. To keep `xhigh`, he turns thinking back on, for example by unsetting `MAX_THINKING_TOKENS`, which he had set to 0, or by removing `"alwaysThinkingEnabled": false` from his settings if that line is there.